**Where in the UI is the ID that the Anthropic Terraform provider wants for `organization_id`? I belong to more than one organization and don't want to grab the wrong one.**

For Claude Tag, make your Claude Enterprise organization the active one in claude.ai, then open **Settings > Account** (https://claude.ai/settings/account). The value labeled **Organization ID** is what goes in `organization_id`.

Your caution is justified, because a Claude Console organization is separate from a Claude Enterprise organization, and the beta Claude Tag API works only with the Enterprise one. If Terraform should manage both, use the provider's multiple identities and write a provider block for each organization. The block used for Claude Tag also needs an Enterprise Admin API key from that Enterprise organization.